**Memo to a head of support: the case for Claude as ticket classifier**

**Decision requested:** approval to classify incoming support tickets with Claude, a large language model (LLM), in place of a traditional machine learning (ML) model.

**How the recommendation was reached.** Anthropic names seven indicators that an LLM such as Claude suits a classification task better than traditional ML:

1. Labeled training data is limited.
2. Categories are likely to change or evolve over time.
3. Inputs are complex, unstructured text.
4. Classification rules rest on semantic understanding.
5. Classification decisions need explanations.
6. Edge cases and ambiguous tickets should be handled more effectively.
7. Multiple languages must be supported without maintaining separate models.

Items 5 and 7 weigh most heavily for this department.

**Explanations.** Team leads have said that they hesitate to rely on routing they cannot question. Many traditional ML models give little insight into their decision-making, so a surprising result arrives with no reason attached. Claude can return a short explanation with each classification. A lead who reads that explanation has a basis for trusting the automation, and also for adjusting it when needed.

**Languages.** Our customers now write in several languages, and more regions are planned. With traditional ML, every supported language typically brings its own model or an extensive translation process. Claude's multilingual capabilities allow it to classify tickets in various languages without separate models or that translation work, which simplifies support for customers around the world.

**Suggested follow-up.** Each team lead should mark which of the remaining five indicators describe their own queue, so that the final decision reflects the whole list.